An SWA trust domain is the first thing to have ready before federating Idira Secure Workload Access (SWA) to the Claude API through Workload Identity Federation. It needs a node group that assigns the workload a SPIFFE ID, and its `jwt.token_ttl` must be `3600` seconds or less. The limit exists because Anthropic by default rejects JWT-SVIDs (the identity tokens that SWA issues) that last longer. The SWA Agent also has to be running on the host of the workload.